**Gateway alias doesn't get its model's context window**

When a Claude apps gateway offers a model under an alias that Claude Code doesn't recognize, the window for that alias has to be corrected as a separate step, the same correction Claude Code provides for gateway or custom model IDs. Defining the alias under `models` in `gateway.yaml` isn't enough. The reason is that Claude Code's context window sizing ignores the alias's `upstream_model`.